Priya has spent a week building a tool server that lets Claude look up shipments for her logistics firm. It finally runs, and she wants to know what stands between working code and a release that other people can find.

The `build-mcp-server` skill, part of the `mcp-server-dev` plugin in Anthropic's claude-plugins-official repository, covers this stage for Model Context Protocol (MCP) servers. Its Phase 6 is called "Test in Claude and publish", and it begins once the server runs. There are four steps:

1. Test against real Claude.
2. Run the pre-submission checklist.
3. Submit to the Anthropic Directory.
4. Recommend shipping a plugin that wraps the MCP server with skills.

Each step links to a page under `https://claude.com/docs/connectors/building/`. For Priya's third step, that page is https://claude.com/docs/connectors/building/submission.